Linked billing (beta) lets a Claude Console organization pay Anthropic directly for Claude usage in a third-party app, but three groups are excluded. Organizations that get Claude through a cloud provider, such as Bedrock, Vertex AI, or Foundry, can't link. Claude subscription plans (Pro, Max, Ultra, Team, and Enterprise) can't be linked. Claude Console organizations that pay through the AWS, Google Cloud, or Azure marketplace can't use the feature either.